**Microsoft Graph decides the connector's proxy**

The Microsoft Graph host is what Claude Desktop on 3P looks up when choosing a proxy for calls to Microsoft from its local Microsoft 365 connector. The lookup happens at connector start and yields the app proxy, which comes from a pinned key (`egressProxyUrl` or `egressProxyPacUrl`) or else the OS settings. Host-by-host routing through a proxy auto-configuration (PAC) script applies under three conditions together: version 20.24353.0 or later, a script pinned with `egressProxyPacUrl`, and a connector that started with no proxy.